Tracing a great-grandmother's emigration means following leads through ship manifests, parish indexes and the open web. A genealogy service uses Claude Opus 4.7 for those hunts, and also for written family histories and routine record descriptions. One fixed setting doesn't suit all three jobs.

The Messages API's `effort` parameter sets how many tokens Claude spends on each request. For exploratory tasks such as repeated tool calling, detailed web search and knowledge-base search, Claude Opus 4.7's recommended starting level is `xhigh`. Expect meaningfully higher token usage than at `high`. The API default is `high`, so the ancestor hunts must set the level explicitly:

```json
"output_config": {"effort": "xhigh"}
```

The family histories can stay at `high`, often the best balance of quality and token efficiency. The record descriptions fit `medium`, the setting for an average workflow that needs good results at lower cost.